Marco's team has pasted the same long checklist string into several scripts that launch report-writing agents. The copies have drifted apart, and nobody reviews edits to them.

Outcomes in Claude Managed Agents (beta `managed-agents-2026-04-01`) accepts the rubric, meaning the criteria that the grader agent checks work against, in two forms within the `user.define_outcome` event. Inline text is fine for a notebook:

```python
rubric = {"type": "text", "content": "Confirm the report states a dollar range."}
```

For production, upload the rubric once through the Files API and reference it by file ID:

```python
rubric = {"type": "file", "file_id": rubric_file_id}  # ID of the uploaded rubric
```

Either dictionary goes in the event's `rubric` field. With the file form, Marco's sessions can all reuse one rubric, and the team can review it like code.